Trusted organizations get an exemption under the Claude API restrictions on Claude Managed Agents (beta) cloud sandboxes with `limited` networking. Some calls from these sandboxes fail when the key belongs to another organization, meaning a Claude organization other than the one running the session. Access tokens and API keys from your trusted organizations don't count as another organization's. The exemption has one exception, which is a call that triggers a Claude Code routine.